**Which Claude API call stores a file?**

A developer who wants to put a file on the Claude API, and get back a record describing it, sends the file as multipart form data. The record that comes back is an object of the type `FileMetadata`. This operation is named Upload File, and it is reached with the `POST` method at the path `/v1/files`. On the direct Claude API, the full address is `https://api.anthropic.com/v1/files`, and the request's content type is `multipart/form-data`.